The retrieval prompt for a dynamic workflow in Claude Managed Agents (beta) is an ordinary `user.message` with fixed wording. A dynamic workflow is the plan the agent wrote for a workflow run, and the prompt asks the agent to print it. It is sent after the work is done, and the reply is a paid turn. With the Python SDK:

```python
client.beta.sessions.events.send(
    session.id,
    events=[{
        "type": "user.message",
        "content": [{
            "type": "text",
            "text": "Print the workflow that you started the run with, word for word, in one code block. Do not start another run.",
        }],
    }],
)
```

This is a one-off request and does not belong in application code unless the user asks for it there.